**How to work through a WhatsApp inbox with the Business API Inbox for WhatsApp plugin**

These steps cover Business API Inbox for WhatsApp, the Claude marketplace plugin for managing a TimelinesAI inbox from Claude.

1. **Confirm the number.** A WhatsApp Business API number connected to TimelinesAI is required before the plugin can be used. If you do not have one yet, set one up in TimelinesAI.
2. **Know whose permissions apply.** The plugin's listing states that every action runs under your TimelinesAI permissions. That covers sending a message as well as organising chats.
3. **Find the chats that are waiting.** From Claude, look for the chats that need a reply.
4. **Prepare the response.** You can either reply to the chat or send an approved template.
5. **Read it before it goes out.** The listing's warning is direct: "Messages are real, so check them before sending."
6. **Organise the chat.** Labelling, assigning and closing chats can all be done from Claude too.

The order of the later steps is a suggestion, and a given chat may need only some of them. The first step is a condition of using the plugin at all, and the check in the fifth step applies whenever a message is about to be sent.